**Using a tool's data directly in client code**

An application that calls Model Context Protocol (MCP) tools can read data from a result in its own code. The TypeScript MCP tutorial client, docs version 2026-07-28, does this to print a line naming the tool and counting the items it returned. The count is reported only when the data is an array:

```typescript
if (Array.isArray(result.structuredContent)) {
  finalText.push(
    `[${toolUse.name} returned ${result.structuredContent.length} items]`,
  );
}
```

The field of the tool result that supplies this directly usable data is `structuredContent`.